A tea importer runs two agents on an older team setup. The sourcing agent lists two helpers plus a second model it consults; the tasting-notes agent lists only the consulted model. The developer needs to know where each entry goes in the newer format.

For Claude Managed Agents (beta), moving from `coordinator` to `multiagent_20261001` maps entries this way. The `agents` entries become `subagents.predefined_agents`, in the same forms. An advisor entry, the model an agent consults mid-turn, becomes its own member, `advisor: {"type": "enabled", "model": ...}`.

When the advisor was the only entry, the agent does its own work, so `subagents` and `workflows` are both disabled:

```python
multiagent={
    "type": "multiagent_20261001",
    "advisor": {"type": "enabled", "model": advisor_model},
    "subagents": {"type": "disabled"},
    "workflows": {"type": "disabled"},
}
```

Each agent's whole block goes in a single `agents.update()`. Amazon Bedrock supports neither this type nor advisor models.